The Zoho CRM MCP server, a listing in the Claude marketplace, provides four tools for finding and reading records: Search_Records, Get_Records, Get_Record and executeCOQLQuery. The first three names use capitalized words joined by an underscore, while executeCOQLQuery is written in camel case with no underscore. Get_Records and Get_Record differ in name only by the plural ending.